Marisol, a backend developer, starts a long refactor in Claude Code before dinner and worries that her claude.ai usage limit will stop it halfway. She used to set an alarm for the reset time so she could come back and type "continue."

The alarm is unnecessary on Claude Code v2.1.234 or later. The Boolean setting `autoContinueAtUsageLimit` defaults to `true`, so when a claude.ai usage limit stops the session, Claude Code waits in that open session and picks the task up automatically once the limit resets.

If Marisol would rather decide each time, she can switch it off in her user settings, `~/.claude/settings.json`:

```json
{
  "autoContinueAtUsageLimit": false
}
```

With `false`, Claude Code no longer begins the wait by itself, but she can still start one from the usage-limit options menu.